A developer at a hotel chain maintains a "last seen" column built from sign-in entries in the Compliance API Activity Feed. On hearing that the feed now records less, she prepares to copy a year of entries elsewhere and rewrite the sign-in logic.

Neither job is needed for the part she relies on. The change of November 13, 2026 limited activities that belong to a member's account, such as sign-outs, account deletions, and sign-ins by email link or social login, to members whose email domain the parent organization had verified. It left two things alone: SSO sign-ins were recorded as before, and activities recorded before the change stayed in the feed.

Her column can go stale only for members on unverified domains who sign in without SSO. Verifying those domains restores the recording, but it can affect SSO.